**Q: Attaching a Claude Tag Bundle twice to the same Slack channel just hands back the existing attachment, yes?**

Yes. In the Claude Tag API, the attachment of a Bundle to a Slack channel or Slack workspace is called a Bundle Target, and Attach Bundle is the request that makes it:

```
POST /v1/organizations/claude_tag/bundles/{bundle_id}/targets
```

If the Bundle is already attached to the channel named in the request, the response is the existing Bundle Target. The same is true for a workspace the Bundle is already attached to. A script that runs the attach step a second time for the same Bundle and channel receives the Bundle Target that was already there.